**Forward proxy images and the verified MCP tunnel release**

Images built for a forward proxy are tied to the Claude Enterprise MCP tunnel release they were built on. If that release differs from the one being verified for the current install or upgrade, the images have to be built again on the verified release. The rule concerns only engineers who built such images for a network that has a forward proxy.